**Weighing capability, speed, and cost on Claude Platform**

The most capable model can be too expensive at scale, and the cheapest one can fall short on quality. A developer building on Claude Platform therefore asks how capable a model must be for the job, how fast it is, and what it costs, then compares the members of the Claude family on those three points. That evaluation is model selection. For the cost part, Anthropic advises comparing candidates on cost per completed task, not on price per token.